**Administering several organizations with a single credential**

A company whose parent organization holds several organizations might want one script, with one key, to manage all of them through the Admin API. Such a key is created at admin.claude.com. The option arrived with Centralized Management, which came out of beta on December 8, 2026, and it depends on the parent being enrolled and having a Claude Enterprise organization among its organizations.